Matching records by hostname seemed reasonable to the developer building a history view for a public library consortium. Then an admin swapped one catalogue vendor's host for another in the Claude in Slack setup, and the view showed two unrelated items.

The hosts are part of what can change, so they make a poor key. Claude Tag rule events in the Activity Feed include `rule_id`, which ties together the events for one domain entry. When a `ccr_agent_proxy_rule_updated` event arrives, the view should look up the previous event carrying that `rule_id` and compare the two, since each event describes the entry after its change.

The chain can have gaps, because changes made before the Compliance API was first turned on, or while it was off, were never recorded. Path text edits don't surface in the comparison. The Claude Tag API is a Claude Enterprise-only beta.